**Secure connection errors after a host name change**

After renaming the host that her Claude Code runners connect through, Ingrid, a site reliability engineer, finds that sessions fail. The message contains `reach the self-hosted agent proxy at`, and its reason is a certificate or TLS handshake failure.

A runner must complete a TLS handshake with the self-hosted Agent Proxy before each session, so Ingrid should work through these checks:

* The port in the proxy's address is the proxy's TLS port.
* The listener certificate, `tls.crt`, names the host in the proxy's address. If a TLS terminator is in use, its certificate is the one to inspect.
* That certificate hasn't expired.
* The runner trusts both of the certificate authorities (CAs).

Given the rename, the host named in the certificate is her natural first suspect, but the other checks still apply.